**Off by a fraction of a cent: is my sum wrong?**

*I added up the per-project cost rows from Claude's Usage and Cost Analytics API, and the result disagrees with my dashboard in the final decimals. Bug or not?*

First make sure that you're comparing against the right figure. For a report by project or project tag (beta, header `analytics-usage-cost-2026-08-24`), the reference total is what the same request returns once you leave out its group-by values. If your sum and that total differ only in the last few decimal places, rounding explains it.

A bigger difference needs investigating. Begin by checking whether your code skipped the rows that have no project or no tag value, because those rows belong in the sum too.